Amazon Bedrock, the listing separate from Amazon Bedrock (bedrock-runtime), provides adaptive thinking through the Messages API, letting Claude decide per request whether and how long to reason. Its models are Claude Haiku 5.5, Claude Sonnet 5 and 5.5, Claude Opus 4.7, 4.8, 5 and 5.5, Claude Mythos 5 and 5.1, and Claude Fable 5 and 5.1. Not listed are Claude Fable 5.2, Claude Mythos 5.2, Claude Opus 5.6 and 4.6, and Claude Sonnet 5.6 and 4.6.